A market-research tool has Claude gather product specs from several open tabs, and the developer notices that the actions execute strictly in sequence. Hoping for speed, he searches the constructor options for a concurrency switch.

No such switch exists. With the beta browser and computer toolsets in Anthropic's Python and TypeScript SDKs, calls on a single toolset run one at a time, and that behavior can't be disabled. It applies to a browser toolset and to a computer toolset alike. The tool runner's `run_tools_eagerly=True` setting (`runToolsEagerly: true` in TypeScript) does something different: it lets a call begin before Claude's response has ended. Calls on one toolset remain sequential with it on, so the developer should estimate run time with each browser action following the previous one.